Events in the `initial_events` array of a Claude Managed Agents session create request are handled before the response returns. Each one is validated, persisted in list order and given a server-assigned ID. The result is exactly what would happen if the events had been posted to the send-events endpoint immediately after creation, and that endpoint's per-event content rules apply without change.